**Claude apps gateway: organization-wide monthly spend limit**

The Claude apps gateway received a monthly spend limit for the whole organization in Claude Code 2.1.361, dated January 6, 2027. When spending reaches that limit, Claude stops for everyone in the organization. Log events give advance notice: they say when the organization limit is nearly used up, and they do the same for a group's shared budget.